**Bug fix from Claude Opus 4.5 came back with refactored neighbors and docstrings on untouched functions. What prompt wording prevents that?**

Claude Opus 4.5 and Claude Opus 4.6 tend to overengineer, and Anthropic's sample prompt for minimizing that has two rules that match your case, on scope and on documentation:

```text
- Scope: Don't add features, refactor code, or make "improvements" beyond what was
asked. A bug fix doesn't need surrounding code cleaned up. A simple feature doesn't need
extra configurability.

- Documentation: Don't add docstrings, comments, or type annotations to code you didn't
change. Only add comments where the logic isn't self-evident.
```

The scope rule addresses the unrequested refactoring, and it also rules out bonus features and extra configuration options. The documentation rule keeps docstrings, comments, and type annotations off unchanged code, and it allows a comment only where a reader couldn't follow the logic without one.